**Q: What is a "restricted pool" in Claude Tag, and who can assign a Slack channel to one?**

A restricted pool is a self-hosted runner pool that only some members may use. Runner pools have IDs that start with `ccpool_`, and they are one kind of value for `environment_id`, the setting that decides where sessions run.

An organization owner moves a channel or workspace onto or off a restricted pool, and does so in claude.ai. The Claude Tag API, in beta for Claude Enterprise organizations only, refuses both moves with `400`. If your automation needs a channel on such a pool, ask an owner to make the change in claude.ai.